An engineering manager reviewing a proposal for a specification-driven runtime pushes back: a coding agent could write an ordinary database-backed web app, so why build anything more? Sesh Nalla, Datadog's VP of engineering, answered this when explaining why Datadog built Temper, its kernel that verifies and runs agent-written specifications, instead of a CRUD (create, read, update, delete) app.

Nalla agreed that Claude Code can build a CRUD app in TypeScript or Python very well. His objection was structural: in normal CRUD apps "the control logic is spread across routes, database constraints, service code, background jobs, and documentation." Good tests and coverage do not change this, he said, because the operational mode, which generally takes the form of a state machine, stays implicit in the codebase. The manager can test the argument by asking the team where an app's states and transitions are written down in one place.